Country, currency and financial year end are the three locale fields on the business profile built during setup of Anthropic's Small Business plugin. Claude takes them from the bookkeeping ledger the owner has connected and states them in a single line. An example transcript with a fictional owner has Claude say, after Xero connects, "I can see the business is in Australia, invoicing in AUD, with a 30 June year end". This step is required by the happy-path pass criteria of the smb-onboard skill.